A legal operations manager, Tobias, opens a data room and finds far more documents than his small team expected. His colleagues also like working in the dedicated review platform they already know. He needs a way to move the batch there.

The corporate-legal plugin in Anthropic's claude-for-legal GitHub repository includes a skill for this, `ai-tool-handoff`. It hands bulk document review to Luminance or Kira. Two conditions call for it: the corpus is too large, or the team prefers a dedicated platform. Either is enough, and Tobias has both.

The plugin's `tabular-review` skill, which builds a cited spreadsheet of data points across documents, is the in-house alternative. It advises being run first on whatever it can handle, so the residue is what `ai-tool-handoff` passes on to Luminance or Kira.